A mid-career developer at a systems integrator has heard that AI will shrink consulting and asks whether his skills will still be wanted. Justin Spratt, Executive, AI Partnerships at Quantium, the Australian-headquartered AI and data analytics firm, addressed this in a Q&A with Anthropic. He said traditional software engineering was giving way to AI-native engineering, "where engineers can spec, build, and deploy agents in days." On Quantium's side, he said, demand for AI-native engineers and for the consultants who can pair with them was increasing, not decreasing. He also acknowledged a workforce-retooling challenge: Quantium believed consulting firms and systems integrators still required significant skills uplift to build full agentic workloads. For the developer, Spratt's account points to retraining rather than disappearing work.